# Self-test: registering Google Cloud storage through the Admin API

All four problems concern customer-owned storage for Enterprise Frontier Safeguards (beta). Registering a Google Cloud Storage bucket creates an External Storage, Anthropic's record of that bucket, from the fields in `provider_config`.

**1. An administrator wants to reuse an existing bucket called `team-google-logs`. What are the two objections?**
The `bucket_name` has to be new, because the Terraform file creates the bucket. It also can't contain `google` or start with `goog`. A valid name runs 3 to 63 characters, uses only lowercase letters, digits and hyphens, and opens and closes with a letter or digit.

**2. A request names a multi-region location. Why is that wrong, and where are the valid choices?**
The `region` field accepts a single supported region, which excludes dual-region and multi-region locations. **Connect storage** in the Claude Console lists the options. After an `unsupported_region` error, switch to `us-east5` or another region on that list.

**3. Registration succeeded with the wrong region, and no workspace uses the bucket yet. How is it corrected?**
Delete the External Storage, then register the bucket again with the right region. The same remedy covers every `provider_config` field.

**4. Which `error.details.error_code` matches each case: (a) Anthropic hasn't approved the organization, (b) Google Cloud Storage isn't available to it for this feature, (c) Anthropic doesn't offer it customer-owned storage?**
Case (a) is `grant_required`. Case (b) is `provider_not_allowed`, and the action is to contact the Anthropic account team. Case (c) is `organization_not_eligible`, whose `message` explains why or directs you to the account team.